Several Claude for M365 requests from one device can show an identical session ID on the same UTC date, even though they are not chat messages. This happens when the requests are of one kind, for example the calls that write the status line shown while Claude thinks. The Office add-in builds their ID from the request kind, the random device identifier, and the UTC date, so the value repeats. Such requests are helper requests, and the repeating value is the helper request session ID.